Mei maintains an MCP server distributed through npm and wonders how a public listing gets tied to her actual package. She had thought of mentioning the listing's name in her README.

The MCP Registry, currently in preview, has a defined mechanism: it verifies that a server's underlying package matches the server's metadata. For npm packages, the check requires an `mcpName` property in `package.json`:

```diff
 {
   "name": "@my-username/mcp-weather-server",
   "version": "1.0.1",
+  "mcpName": "io.github.my-username/weather",
   "main": "index.js",
```

Mei adds the line before publishing the package to npm. The `mcpName` property is the npm mechanism; PyPI, NuGet, OCI and MCPB packages verify ownership differently, according to package type.